# How to fetch one memory version from Amazon Bedrock with curl

A memory version is one entry in the change history of a memory kept in a memory store. These steps read one through the Claude API beta on Amazon Bedrock, using the Retrieve a Memory Version endpoint, `GET /anthropic/v1/memory_stores/{memory_store_id}/memory_versions/{memory_version_id}`.

**1. Collect the two IDs.** Both path parameters are strings. `memory_store_id` identifies the store that holds the version and has the form `memstore_...`. `memory_version_id` identifies the version you want and has the form `memver_...`. Put them in the shell variables `MEMORY_STORE_ID` and `MEMORY_VERSION_ID`.

**2. Set the AWS values.** The request is signed with AWS SigV4 credentials. The command reads `AWS_REGION`, `AWS_ACCESS_KEY_ID`, `AWS_SECRET_ACCESS_KEY` and `AWS_SESSION_TOKEN`. The region is used twice, once in the host name and once in the signing string.

**3. Add the Anthropic headers.** The endpoint accepts `anthropic-version`, a string, and `anthropic-beta`, an array of `AnthropicBeta` values. Both are optional. The command below sends `2026-10-21` for the first and `managed-agents-2026-04-01` for the second.

**4. Send the request.**

```bash
curl https://bedrock.$AWS_REGION.amazonaws.com/anthropic/v1/memory_stores/$MEMORY_STORE_ID/memory_versions/$MEMORY_VERSION_ID \
    -H 'anthropic-version: 2026-10-21' \
    -H 'anthropic-beta: managed-agents-2026-04-01' \
    --aws-sigv4 "aws:amz:$AWS_REGION:bedrock" \
    --user "$AWS_ACCESS_KEY_ID:$AWS_SECRET_ACCESS_KEY" \
    -H "x-amz-security-token: $AWS_SESSION_TOKEN"
```

The access key ID and secret key are passed together through `--user`, joined by a colon, while the session token travels in its own `x-amz-security-token` header. A successful call answers with status 200 and a JSON object describing the version you named.